Pre-upload testing of a custom Claude skill consists of four checks. First, read skill.md, the skill's core file of metadata and instructions, for clarity. Second, confirm that the description field accurately reflects when Claude should use the skill. Third, verify that every referenced file exists in the correct location. Fourth, test with example prompts to make sure Claude invokes the skill appropriately. Skills are available on Free, Pro, Max, Ultra, Team and Enterprise plans, provided code execution is enabled.